Auto mode, one of Claude Code's permission modes, can block commands, including commands issued inside a subagent. Claude Code 2.1.349 improved it so that it also asks you about a command it blocked in a subagent. The question comes once the subagent has finished, and the improvement applies when Claude Code is connected to Anthropic directly.